**Q: Hey folks, our coding assistant on Claude Opus 4.1 uses the text editor tool, and we wrote a handler for its `undo_edit` command. What happens to all that on Claude Opus 5.6?**

A: Remove any code that uses `undo_edit`, and update the tool declaration. Claude Opus 5.6 accepts a single version of the text editor tool, `text_editor_20250728`, and you declare it with the name `str_replace_based_edit_tool`. In Python:

```python
# Before
tools = [{"type": "text_editor_20250124", "name": "str_replace_editor"}]

# After
tools = [{"type": "text_editor_20250728", "name": "str_replace_based_edit_tool"}]
```

Both values change, so a search-and-replace on the date suffix alone leaves the old `str_replace_editor` name behind.